The `429 Too Many Requests` status is what the Claude Tag API returns once an organization reaches its limit on reads (`GET`) or on changes (`POST` and `DELETE`). Slack's own rate limits can produce it too, on a request to set up a channel. The handling doesn't depend on the cause: read the `retry-after` header, wait that number of seconds, and resend the request. The Claude Tag API is a beta for Claude Enterprise organizations only.